The MindMeister MCP server, offered through MindMeister's Claude marketplace plugin, lets an authorized AI assistant create mind maps in two ways. From a prompt, it can take a topic, an outline or an unstructured brain dump and lay it out as a structured visual map. From existing material, it can take an uploaded file or a pasted outline and convert it into a clean, organized map.